**Header on the create call only, or on continue calls too?**

*My helper attaches a beta value when it opens a Claude message thread, then drops it for later turns.*

Attach it on later turns as well. Message threads are in beta, so a Messages API request that uses them must carry the beta header value `message-threads-2026-08-12`. Both request types use the feature. The first request stores the conversation on the server:

```json
"thread": {"type": "create"}
```

Each later request sends only the messages since the previous response:

```json
"thread": {"type": "continue", "previous_message_id": "<previous id>"}
```

What a continue request does leave out is `system` and `tools`, because the thread keeps the values from the create request. Including either one returns a 400 error.